Two freelancers have a week to prototype a tool that condenses publishing contracts for a literary agency. One of them learns best by reading finished code. The other already expects the agency to ask for search across its whole back catalog of deals.

The summarization recipe in the Claude Cookbook serves both of them. It is at https://platform.claude.com/cookbook/capabilities-summarization-guide and contains a fully implemented, code-based example of using Claude to summarize contracts, which gives the first freelancer something complete to study.

The same recipe has a section on summary indexed documents, also with example code. That technique is an advanced kind of retrieval-augmented generation (RAG): Claude writes a concise summary of every document, then ranks the summaries by relevance to a query. It is the part to read when the agency's request for catalog-wide search arrives.